**Finding out whether a plugin's skills make Claude's output better**

A Claude plugin can load correctly, with every skill showing up, and still leave open whether the output improved. Answering that takes graded results and a baseline in which the plugin is absent. Claude Code supplies both. The author writes eval cases, and a command grades the results and sets them beside a run that doesn't have the plugin. For a plugin such as `expense-reports`, this indicates whether its `file-expense` skill helps. The command is `claude plugin eval`.